Role-based access controls in Claude Enterprise allow an organization to create a custom role that can view the security center, the feature that compares the organization's settings with Anthropic's configuration best practices. A security auditor is one example of such a role. People who hold it can view the security center without being made an Owner.